Picking a sandbox version for a new Claude API project means choosing among three current options and passing over one legacy option. The legacy option can run nothing but Python, and its type is `code_execution_20250522`. The three current types of the code execution tool carry the dates 20250825, 20260120 and 20260521, written as `code_execution_20250825`, `code_execution_20260120` and `code_execution_20260521`. A developer who wants the latest one writes:

```python
tools=[{"type": "code_execution_20260521", "name": "code_execution"}]
```